When someone using Claude wonders how to handle a situation in their business, work or career, whether to go ahead with something, what to do, or how other people dealt with the same thing, the SuperMe plugin has a skill intended for the occasion. Even an offhand "should I" or "what do you think" falls within its stated scope. SuperMe's marketplace listing names this skill `ask-how-others-handle-this`.